**Q: My MacBook keeps warning me that the disk is almost full. Is there anything in the Claude marketplace for that? And would it matter that I mostly type in Portuguese?**

There is a plugin for this called Mac Disk Cleaner, listed in the Claude marketplace at claude.com/marketplace/plugins/mac-disk-cleaner. Its listing describes three ways it frees up disk space on a Mac: it clears caches, it finds large files, and it gives what the listing calls "smart storage recommendations."

On the language question, the listing states that the plugin "Works in any language," so by that claim Portuguese should not be an obstacle. The marketplace page has an "Add to Claude" link for adding the plugin.